A beekeeping advice chat runs fine until its code adjusts something between turns, and then the Claude API answers with a 400 error. The app uses adaptive thinking and sends the model's earlier thinking blocks back with `prefix_mismatch_behavior` set to `"error"`.

The likely cause is the prefix check on thinking blocks, which looks at the content that came before a block. Anthropic tested this on November 9, 2026, on Claude Opus 5.5 and Claude Fable 5.2. In a conversation that had never been compacted, each of three edits got the 400 error: adding one tool to `tools`, rewording the system prompt, and removing a text block from an earlier user turn. The sample was one conversation of each kind per model.

The developer can settle the tool list and system prompt before the first request, leave old user turns intact, and put new material in new turns.